**How to Set Up the claude-for-legal Product Counsel Plugin**

These steps prepare the Product Counsel Plugin (`product-legal`) from Anthropic's claude-for-legal repository for its first review.

**1. Connect a research tool.** The plugin's README advises doing this first, because the citation guardrails depend on it. The tool it names is CourtListener. With no research tool connected, every citation is tagged `[verify]`, and the reviewer note above each deliverable records that sources weren't verified. The skills work either way, and the research tool only takes verification work off your plate.

**2. Connect your tracker.** The plugin ships with five connectors configured in `.mcp.json`: Slack, Google Drive, Linear, Atlassian (Jira issues and Confluence pages) and Asana. Once a tracker is connected, the cold-start interview pulls launch history, the launch-review skill pulls ticket context, and the scheduled launch-watcher agent monitors the calendar.

**3. Run the cold-start interview.**

```
/product-legal:cold-start-interview
```

It connects to your launch tracker (Jira/Linear), reads ten of your past launch reviews, and learns what you actually block versus what you wave through. The result is a risk calibration table that every other skill in the plugin reads from.

**4. Note where the configuration lives.** Your configuration, called the practice profile, is written to this file and survives plugin updates:

```
~/.claude/plugins/config/claude-for-legal/product-legal/CLAUDE.md
```

**5. Tune the profile as you work.** The skills tell you when an output relied on a default that you should tune. You have three ways to change the profile: re-run setup, edit the file directly, or tell a skill to record a new position.